What a name is for tells you where the Anthropic Python SDK keeps it when you write a driver for the beta browser toolset. The arguments of click, navigation, and screenshot calls (`BetaBrowserLeftClickInput`, `BetaBrowserNavigateInput`, `BetaBrowserScreenshotInput`) and the tab entry `BetaBrowserStateTabEntryParam` live in `anthropic.types.beta`. The base class `BetaAbstractBrowserToolset20260801`, the return types `BetaBrowserNavigateResult`, `BetaScreenshotResult`, and `BetaBrowserState`, and the contexts `BetaToolsetCallContext` and `BetaURLContext` live in `anthropic.tools.browser`. The exception a URL policy raises to block an address sits one level up:

```python
from anthropic.tools import ToolError
```